A bioinformatics developer treats her old Claude conversations as a notebook, returning to months-old ones to recall why she made a design choice. Her IT department has announced a new organization setting and asked everyone to save their work first.

She should take the request seriously. After the HIPAA configuration is applied to a Claude Enterprise organization, developers' computers can permanently delete local work that has been idle for 30 days, or for the cleanup period that the administrator or the developer set. That covers sessions in the Code tab of Claude Desktop, Cowork (local mode) tasks, and Claude Code transcripts and prompt history. Deletion can start within minutes of the app next opening. The time to back up is before the administrator deploys managed settings and before the configuration is applied.